Mei covers a maker of home appliances and has to estimate its sales for years ahead. She has unit volumes for some products and only a market-size figure for others.

For Discounted Cash Flow (DCF) models, the valuation reference in the initiating-coverage skill of Anthropic's financial-services repository projects revenue 5-10 years out and offers three approaches. Top-down starts from market size (TAM), applies market share and arrives at revenue. Bottom-up multiplies units sold by price per unit. Hybrid combines multiple drivers, which suits Mei's mixed data.

Whichever she picks, the reference lists five key considerations: management guidance and historical growth; industry growth rates and market trends; competitive dynamics and market share evolution; product pipeline and new market opportunities; and macroeconomic factors.